**Q: Our team's files live on a Windows file share and I'd love to have Claude Code work with them. It rejected `\\server\share` when I tried. What's the right way on Windows?**

Map the share to a drive letter, then hand Claude Code that drive when you launch it. Claude Code refuses UNC paths as working directories, but a mapped drive letter doesn't count as a network path. In PowerShell, for example:

```powershell
net use Z: \\server\share
claude --add-dir Z:\
```

Pass the drive at launch with `--add-dir` instead of adding it once the session is running. A drive letter added mid-session does not yet carry remote-read trust.